**How many tools does the Apify connector list for Claude?**

One. Under its "Tools" heading, the Apify connector's listing in the Claude marketplace shows a single entry, named `readme`. That count is separate from the larger number in the listing's summary, which speaks of thousands of scrapers, crawlers and automations on Apify Store. The thousands refer to what Apify Store offers for extracting data from websites, while `readme` is the only name that the listing gives in the connector's own tool list.